Revnu, an AI growth agent, accepts search and content work that Claude delegates through the Revnu connector. This covers SEO (search engine optimization) and content marketing, and also AEO (answer engine optimization) and GEO (generative engine optimization). The Claude marketplace listing for Revnu states the purpose of AEO and GEO as getting a business cited in ChatGPT, Claude and Google AI answers.